**Q: Containment locations in the claude-for-manufacturing NCR contract: what are the allowed values?**

There are five. The contract for the nonconformance report (NCR), which the `ncr-writeup` skill emits and `root-cause-capa` consumes, defines `location` as a required enum on every containment entry:

```
wip_at_machine
finished_goods
in_transit
at_customer
installed_at_customer
```

Containment records where the affected parts physically are, and these values are the places the contract recognizes. Note that `at_customer` and `installed_at_customer` are separate values. Every one of the five has to appear in the `containment` list, with a zero quantity if that is the count.